**When Claude Code uses your personal login in place of the organization's sign-in**

A locked Keychain is one situation in which Claude Code can't see an Enterprise Admin Console sign-in and uses your own login or API key. Beginning January 5, 2027, version 2.1.359 warned when that happened. For organizations that have their own model provider, provided a terminal can use it, that release also delivered organization-level setup to terminal sessions: the instructions and MCP (Model Context Protocol) servers defined in the admin console.